An API key printed in command output, pasted into a prompt or stored in a file Claude read becomes visible to other people once a Claude Code cloud session or Remote Control session is shared by link. The link exposes more than the messages. Recipients can go through tool calls and results, Claude's thinking and replies, added images, attachment file names, file contents Claude wrote or edited, and the commands either party ran with what they printed.